Covering a site together with its subdomains takes a single entry in a Claude API web tool's domain filter, since listing the parent domain brings the subdomains along. The reverse does not hold: listing `api.example.com` restricts results to that subdomain, leaving out `example.com` and `docs.example.com`. In both cases the entry is written without `http://` or `https://`. These rules govern the `allowed_domains` and `blocked_domains` fields.

```json
{
  "type": "web_search_20250305",
  "name": "web_search",
  "allowed_domains": ["api.example.com"]
}
```